**Q: Am I right that the earnings-analysis skill goes past recapping the quarter and revises the forecasts too?**

That's correct. Updated estimates are one of the critical requirements in the `earnings-analysis` skill, part of Anthropic's `anthropics/financial-services` repository. The skill tells Claude to update forward estimates based on the quarter's results. It also requires old versus new estimates to be shown clearly, so a client can see the revision, and it requires an explanation of what changed and why. An earnings update that printed only the new numbers, without the prior ones or the reasoning, would fall short of these instructions.